**Q: Am I right that Medkit grades you at the end of a case, using real clinical guidelines?**

Yes. Medkit, the medical training tool that Bedirhan Keskin built for the Built with Opus 4.7 Claude Code hackathon, ends each case with an assessment by an agentic grader. The grader evaluates the full encounter against the same published clinical guidelines that a board examiner would use. Before that point, the medical student works through the case on a simulated patient: taking the medical history, ordering labs, reading imaging, making a diagnosis and prescribing treatment.